When an approved specification (`spec.md`) comes out of the Design stage, the next step is to let Claude ask questions about it and to refine an implementation plan over several rounds, stopping once the engineer is satisfied. Claude Academy's playbook for an AI-native software development lifecycle recommends beginning sessions this way by default. The Claude Code feature used for this interview and iteration is plan mode.